**Reading the permission grants on a Confluence Cloud space**

Checking which permissions have been granted on a Confluence Cloud space is a read that the v2 API supports. The response is a list of grants, each pairing a principal with an operation in the form `{principal:{type,id},operation:{key,targetType}}`. Because the call is v2, the space is identified by its numeric ID rather than by a key such as `ENG`. Anthropic's confluence-api skill in the claude-tag-plugins repository lists the endpoint for this as:

```
GET /api/v2/spaces/{id}/permissions
```